An estimator needs to price a part, but the plant has no record of operation steps in any linked system or file. She wants to know what the price will rest on.

With no routing connector and no routing file, the data-consolidate skill in the Claude for Manufacturing plugin tells Claude to name the `routings` tab of its dataset as missing, not leave it empty. An empty routings tab reads as "this part has no operations." The same holds for the `operation_actuals` tab, which carries closed-job actuals.

Claude is also to say in one line which quoting rungs, the levels of evidence that a quote can start from, are removed. Without routings, the `quote-build` skill starts at closed-job actuals. Without either routings or actuals, it starts at a geometry-derived or first-principles estimate.